A backend engineer has one enormous prompt that tries to do a whole job in a single call. Its output is uneven, and every edit risks breaking something else. He looks for a company that has organised such work differently.

Dolly, whose platform for UK teachers runs on Claude, uses multi-stage prompting, in which a task passes through a sequence of prompts. To manage the stages, Dolly built a custom workflow in Amazon Web Services (AWS) Step Functions, with Amazon Bedrock providing model inference, the step where Claude actually runs.

CTO Owen Morgan described the design in Anthropic's Dolly case study: “We break complex tasks into focused steps, each handled by a separate Claude prompt. This improves output quality and makes our system easier to maintain.” Those two benefits are Morgan's claims, and they match the engineer's two complaints.